The books at Amara's medical equipment distributor close on a slightly different day each month, so she keeps checking by hand before she can rerun her forecast. She has already saved her forecasting routine in Claude as a skill named `/forecast-scenarios`.

A scheduled task automates the checking. The re-forecast is monthly, but she schedules a weekly check for the new close. She can open Scheduled in the sidebar or simply ask Claude:

```
Set up a scheduled task for every Monday at 9am: if new actuals have closed, run /forecast-scenarios against them, write the updated model and scenarios to Planning / FY-forecast, and save the assumptions memo alongside.
```

When new actuals have closed, the skill rebases on them and refreshes all three scenarios. If the task uses a folder on her computer, that computer must be on and awake with the Claude desktop app open.